Turn seven of a kitchen-renovation estimate fails, though turns one through six went through. The app rebuilds each Claude API request from several database tables, and the 400 `invalid_request_error` begins:

```text
messages.5.content.0: Invalid `signature` in `thinking` block. The block is bound to a different conversation.
```

A thinking block holds the model's reasoning from an earlier turn. When an app sends one back, the API runs a prefix check on it, and this error reports a failed check. The two numbers locate the first failing block: message index 5, content index 0.

That position narrows the search. The developer retrieves the request that was sent when the model produced the block and compares three things with the failing request: `system`, `tools`, and the messages before the block. A difference there points to the code that edited the conversation.